**Does Sumble say anything about how much time its Claude plugin saves?**

It does, in general terms. Sumble's listing in the Claude marketplace claims that the plugin turns hours of manual account research into a single query. Account research means gathering information on a target company, such as the technologies it uses, the people who work there and the roles it is hiring for. The time comparison is the listing's own claim, and it is expressed only as "hours of manual account research" against "a single query", with no specific number of hours attached.